**Q: I think a bill keyed twice in Xero wouldn't show up if you only checked the bank feed for duplicates. Is that so?**

That is so. A bill entered twice sits in Xero as two documents with status `AUTHORISED`, meaning approved and unpaid. Until one of them is paid, no bank line exists for it, so a duplicate scan run on bank lines cannot see the double entry. The month-end-prep skill in Anthropic's Small Business plugin accounts for this: on a Xero ledger, Step 4 of the close, the duplicate check, scans bills and invoices rather than bank lines.